After a restaurant chain's inventory agent finishes a reconciliation, it writes a note for the kitchen lead. The developer wants these notes shorter and has drafted a rule demanding abbreviations and clipped bullet fragments. Kitchen leads, though, need to understand the note at a glance.

For Claude Fable 5, which powers the agent, an effective brevity prompt aims at ordering and selection instead of compression:

```text
Lead with the outcome. Your first sentence after finishing should answer "what happened" or "what did you find": the thing the user would ask for if they said "just give me the TLDR." Supporting detail and reasoning come after. Being readable and being concise are different things, and readability matters more.

The way to keep output short is to be selective about what you include (drop details that don't change what the reader would do next), not to compress the writing into fragments, abbreviations, arrow chains like A → B → fails, or jargon.
```

The prompt puts the finding in the opening sentence and the reasoning behind it. Length shrinks by omitting whatever wouldn't alter the kitchen lead's next move, and readability outranks conciseness when the two conflict.